Before approving a new tool, an IT administrator at a university lab wants an inventory. What pieces does the database add-on for Claude contain, and does any of it run on the researchers' own machines?

The MongoDB (Self-Managed MCP) plugin lists its contents in the Claude marketplace. It includes one component named MongoDB, which runs on the user's computer. It also includes seven skills:

- `mongodb-atlas-stream-processing`
- `mongodb-connection`
- `mongodb-mcp-setup`
- `mongodb-natural-language-querying`
- `mongodb-query-optimizer`
- `mongodb-schema-design`
- `mongodb-search-and-ai`

So the administrator's answer is yes: the MongoDB component runs on each researcher's computer. The seven skills cover stream processing, client connections, server setup, natural-language queries, query optimization, schema design, and search.